# Code review: a launcher script for Claude Code

The pull request adds a team tool that validates a plugin, installs it and starts Claude Code.

```bash
claude plugin validate
claude plugin install "$PLUGIN"
claude
```

It also adds a permission rule:

```json
{
  "permissions": {
    "allow": ["Bash(PORT=* npm run dev)"]
  }
}
```

**Comment on line 1.** Our plugin has a TypeScript hooks module. Claude Code 2.1.323 (November 12, 2026) added type checking of that module to `claude plugin validate`, but each finding is only a warning. The description says type findings should fail validation, so the line needs to be `claude plugin validate --strict`.

**Comment on line 2.** The tool is meant to tell people whether setup is finished. Add `--json` to the install. Version 2.1.323 put `unsetOptionCount` in that result, and it reports how many of the plugin's `userConfig` options still have no value set. A count above zero means that configuration remains.

**Comment on line 3.** People resume sessions through our tool. The same release added `CLAUDE_CODE_RESUME_HINT_COMMAND` for programs that start Claude Code. If the launcher sets it, the exit hint names our resume command.

**Comment on the rule.** The `*` sits inside the value of the variable `PORT`. Version 2.1.323 added a start-up warning for Bash allow rules written this way, and `Bash(PORT=* npm run dev)` was the example given for it. Everyone whose session loads this rule on a version with that warning will see it at start-up, so please reconsider the wildcard.

**Verdict.** Changes requested. All four comments assume 2.1.323, which `claude --version` can confirm.